The three loading levels of an Agent Skill, a directory that packages expertise for Claude on Claude Platform, each carry their own token cost. Level 1 is metadata, the `name` and `description` from the YAML frontmatter: it is always loaded at startup and takes about 100 tokens per Skill. Level 2 is instructions, the body of `SKILL.md`, which takes under 5k tokens and loads when the Skill is triggered. Level 3+ is resources, the bundled files, which cost nothing until they are accessed.